`<connection-string>` and `<old-version>` are the two placeholders in the Kubernetes backup command for upgrading self-hosted Claude Managed Agents:

```bash
set -o pipefail
PGSSLMODE=require pg_dump -d '<connection-string>' -Fc \
 | age -r "$(cat cma-backup.agepub)" -o cma_server-<old-version>.dump.age
```

The connection string comes from `migrate.database.url` in the server values file, or from `database.url` if the first isn't set. Remove any password, since the command prompts for one, and point certificate paths at copies on the machine running the backup. `<old-version>` is the old release's number. The `age` tool encrypts the dump with the public key in `cma-backup.agepub`.